`iss`, `sub`, `aud` and lifetime each have an expected value in an Idira Secure Workload Access JWT-SVID (SPIFFE identity token) used with Workload Identity Federation for the Claude API. `iss` is the issuer URL you registered. `sub` is the SPIFFE ID your rule matches. `aud` contains `https://api.anthropic.com`. The lifetime, `exp` minus `iat`, is `3600` seconds or less unless you raised the issuer's maximum. A wrong `aud` is fixed by requesting the JWT-SVID with the Anthropic audience.